**Q: My `mcp_tool` hook in Claude Code fired twice when its MCP server restarted. It used to just block. What changed?**

Claude Code 2.1.354 (December 21, 2026) changed `mcp_tool` hooks to retry instead of blocking when their server restarts or its connection keeps dropping. Because of the retry, a hook may run twice. To block if the retry fails, set this on the hook:

```json
"onFailure": "block"
```

Admins should know about a second hook change in that release. With managed `PostToolUse` hooks, a failed tool call was changed to stay an error when the hook rewrites its output, so such a hook can't turn a failure into a success.